**Q: How do I check that a webhook request really came from Zoom?**

The Zoom plugin's webhook example, in the guide "Retrieve Meeting Details and Subscribe to Events", verifies a signature. It reads the `x-zm-signature` and `x-zm-request-timestamp` headers, builds a message from `v0`, the timestamp and the JSON body, and hashes that message with HMAC-SHA256 keyed by `ZOOM_WEBHOOK_SECRET`. The hex hash, prefixed with `v0=`, has to equal the signature header.

```javascript
const signature = req.headers['x-zm-signature'];
const timestamp = req.headers['x-zm-request-timestamp'];
const payload = `v0:${timestamp}:${JSON.stringify(req.body)}`;

const expectedSignature = `v0=${crypto
  .createHmac('sha256', process.env.ZOOM_WEBHOOK_SECRET)
  .update(payload)
  .digest('hex')}`;

return signature === expectedSignature;
```

When the two values differ, the handler answers with HTTP 401 and the text "Invalid signature".